Retrieving, changing and archiving a single agent are three separate operations in the beta Agents API of Anthropic's Claude API, and each puts the agent's ID in the URL as `{agent_id}`. Retrieval uses the `GET` method, while both updating and archiving use `POST`. Archiving is told apart from updating by a trailing path segment: it goes to `/v1/agents/{agent_id}/archive`, whereas retrieval and update both go to `/v1/agents/{agent_id}`.

```
GET /v1/agents/{agent_id}
POST /v1/agents/{agent_id}
POST /v1/agents/{agent_id}/archive
```